# Inspecting runs and testing tools in the macOS computer-use quickstart

Exercising tools by hand in the claude-quickstarts computer-use-best-practices project is done with a FastAPI tool-tester that has per-tool forms and click-to-coordinate, found in `tool_panel/`. Transcripts can be read in a Streamlit viewer, located in `trajectory_viewer/`. The resize/rescale round-trip is shown by a label-localization demo in `localization_demo/`. These three developer interfaces take their design tokens from a shared `assets/anthropic.css`, and all of them sit under the `dev_ui/` directory.